Claude Tag, the Claude app that works in Slack channels, treats Slack Connect channels as a special case. A Slack Connect channel is one that your workspace shares with another company. Claude replies in such a channel only where an Owner or a Claude Tag admin of your Claude organization has turned it on, and even then it works with limited access.